After a dropped connection, a ferry operator's admin script cannot tell whether its request to set a plugin collection's access default in Claude Enterprise went through. The developer is wary of sending it a second time.

Repeating it is harmless. In the Plugins API, writing the `default_installation_preference` that a marketplace already holds changes nothing.

```python
client = anthropic.Anthropic()

client.organization.plugin_marketplaces.update(
    "marketplace_01Lp8uM5qS1yG6tV3aW4kQ7r",
    default_installation_preference="not_available",
)
```

One case looks like a repeat and is not. A marketplace whose default was never set displays `not_available` while holding no setting at all. Its first write counts as a change even if the value sent is `not_available`, and a change is recorded as a `marketplace_updated` event. Running the Python call above a second time on that marketplace is then a true no-op. The key needs the `write:plugins` scope.